**Q: I assumed Canopy's Kanban board was locked to the classic three columns, To Do, In Progress and Done. Is that what the spec says?**

No. The Canopy build plan, `prompts/canopy/BUILD_PLAN.md` in Anthropic's archived GitHub repository anthropics/riv2025-long-horizon-coding-agent-demo, gives the board four default columns: "To Do", "In Progress", "In Review" and "Done". Those are only defaults, because the plan makes columns configurable per board. What it does fix is the geometry: every column is 300px wide, with a 16px gap between columns, and the columns sit in a container that scrolls horizontally.